A platform engineer named Tomás runs a fleet of Model Context Protocol (MCP) servers behind a proxy. To decide where each call should go, he wrote a script that opens every request body, parses the JSON and pulls out the method. It works, but it adds delay and burns CPU.

MCP proposal SEP-2243, created 2026-02-04 and now Final, addresses exactly this for the Streamable HTTP transport. It copies key fields from the JSON-RPC payload into standard HTTP headers, such as `Mcp-Method` for the method. Load balancers, proxies and observability tools can then route and process MCP traffic by reading headers, without deep packet inspection, which lowers latency and computational overhead. Tomás can match on the header instead of parsing bodies. Because the SEP is a historical record, he should confirm the header rules against the current MCP specification.